`calculated-data-aggregate-document` is the location in the Allotrope Simple Model (ASM) structure that holds values computed from raw measurements. The field classification guide of the instrument-data-to-allotrope skill, part of the Bio-Research plugin in the anthropics/knowledge-work-plugins repository, gives the rule for it: if a value was computed from other measurements in this analysis, it belongs in `calculated-data-aggregate-document`. The guide also asks that a `calculation-description`, a field stating how the value was obtained, be included when possible.